**Which MuuMuu Domain plugin tools cover finding and buying a domain?**

Four tools in GMO Pepabo's MuuMuu Domain plugin, the connector for the Muumuu Domain registration service, deal with finding and buying domains:

- `search-domains`
- `quote-domain-purchase`
- `purchase-domain`
- `get-domain-purchase-status`

Their names cover searching, quoting, purchasing and checking a purchase's status. Although one tool is called `purchase-domain`, GMO Pepabo says that no card is charged from the conversation. The connector returns a secure checkout link, and the user completes the payment on muumuu-domain.com with 3-D Secure.